**Can Claude in Slack look things up in our Notion wiki? And could it also check drafts against our review criteria?**

Claude Tag, which is Claude in Slack, handles both once an admin has connected Google Drive, Notion or Confluence for the channel. The first job is "Find answers in your docs", available to anyone: Claude looks up policies, runbooks and prior decisions, and it replies with the place where it found the answer. The second is "Review documents against a checklist", intended for ops, compliance or anyone who reviews against criteria: Claude checks documents in the connected tool against a checklist or policy and posts its findings item by item. Either job needs one of those three tools connected.